**Q: We run a live service on the Claude API from the Console organization linked to our Team plan. When the monthly API credits are used up mid-cycle, does traffic keep flowing?**

It depends on what else the linked Claude Console organization has. If it has purchased credits or auto-reload, usage continues and draws from those once the monthly credits from a Max, Ultra, or Team plan are spent. If your organization is invoiced through Anthropic sales, usage beyond the credits is billed as usual. An organization with no other credits is the case to avoid for a live service, because its API requests stop until the next monthly credits arrive.